Five adjustments survived early testing on a fitness coaching app's Claude API calls, and the maintainer would rather not carry code that does nothing. One of them looked helpful when measured by itself against the original setup.

The removal check in a measured latency search decides its fate. This search compares many changes on the project's eval, and once a winning setup is chosen it switches each kept change off once while leaving the rest on. If switching a change off alters nothing measurable on what that change targets, the change comes out of the result, since fewer changes is better. For the coaching app, an adjustment meant to shorten the wait is judged on that wait. Should its removal leave the seconds measurably unchanged, the chosen setup goes forward with four changes instead of five.